**Missing cost figure in the variant table: what do I print?**

*Hillclimb results page for a Claude API app, cost column. Couldn't compute the cost for one variant, and my script defaults to zero. Leave it?*

Change the default. A cost you could not compute is written as "not measured", and never as `$0`. A zero reads as a real figure saying the variant was free, when in fact no figure exists. Since the page is generated by a script from the run's files, handle the missing value there: when the cost can't be worked out, have the script print the words "not measured" in that variant's cost cell.